The "pages consulted" panel of a news briefing app is always empty, although the assistant clearly searched. Its stream handler collects content only from incremental update events and ignores whatever comes with the event that opens a block.

That handler misses the results. In Anthropic's example of a streamed Claude Messages API response with the web search tool on Claude Opus 5.6, the results come whole inside the `content_block_start` event of a `web_search_tool_result` block. Shortened, the sequence is:

```sse
event: content_block_start
data: {"type":"content_block_start","index":2,"content_block":{"type":"web_search_tool_result","tool_use_id":"srvtoolu_014hJH82Qum7Td6UV8gDXThB","content":[...]}}

event: content_block_stop
data: {"type":"content_block_stop","index":2}
```

The stop event follows directly, and no `content_block_delta` events fall between the two. The app should therefore read `content_block.content` as soon as a start event of type `web_search_tool_result` arrives. Text and the search query do build up through deltas, so the handler needs both paths.